**Is there an ordered to-do list for porting an existing agent over to Claude Managed Agents? I want to turn it into tickets.**

Six tickets cover a migration to Claude Managed Agents (beta):

1. Create an environment with the networking and runtimes that the agent needs.
2. Move the system prompt and tool selection into an agent definition.
3. Swap your loop for a session plus that session's event stream.
4. Upload local files that the agent reads through the Files API, and mount them as `resources`.
5. Run custom tool handlers inside your event loop, answering `agent.custom_tool_use` events.
6. Run a test session before production traffic is pointed at the migrated flow.

On Amazon Bedrock, parts of this process don't apply as written, so read the Claude Managed Agents for Amazon Bedrock guide first.